"SAML Custom Connector (Advanced)" is the OneLogin application type used to create the Claude app for single sign-on. In the OneLogin Admin portal, go to Applications → Applications → Add App, search for "SAML Custom Connector", and select "SAML Custom Connector (Advanced)". Name the application "Claude" and click "Save". This is the first configuration step in OneLogin for Claude Team plans, Enterprise plans, and Console organizations that have a parent organization.